"Set up your everyday tools" is a step in the "claude-for-work" collection on Claude Academy, found at academy.claude.com/collections/claude-for-work. The step gives the learner two options and asks them to pick one. The first option is working in a spreadsheet with Claude, and the second is making a slide deck.